Marisol has just finished a bug fix with Claude in her terminal. The chores that follow are familiar: open the pull request, look it over, wait for the checks, answer the comments. She would rather hand them off from where she is.

Anthropic announced a command for this on November 23, 2026, alongside Claude Ship, and described it as rolling out in Claude Code:

```
/ship
```

When a change is finished, Claude opens the pull request, reviews it, and works on feedback and failing checks while the session stays open. Marisol therefore keeps her Claude Code session running while that work goes on. One platform limit applies: monitoring isn't available on native Windows, which matters to her teammate who develops there.